The CloudBees Unify MCP Server is a Claude marketplace connector that gives an AI agent direct access to CloudBees Unify, a DevSecOps platform. Besides the tools whose names start with `automation_` or `flag_`, its listing shows seven others:

- `actions_list`
- `branches_list`
- `controllers_data_get`
- `controllers_list`
- `endpoint_add`
- `endpoint_list`
- `extensions_list`

Five of these seven names end in `_list`.